Reading the text of a 403 tells a developer which fix applies in a `limited` Claude Managed Agents cloud sandbox (beta). A message like `The organization that sent this request is not allowed from this sandbox.` is a Claude API restriction, solved by moving the call out of the sandbox. A message that identifies a specific blocked host is different: it points to the environment's networking setup and the hosts allowed there. That second kind is the blocked-host 403.